The `upstream` block of `config/mcp-proxy.yaml` can carry an `allowed_ips` list, which tells the proxy of an MCP tunnel on Claude Platform (research preview) which addresses it may dial for upstream MCP servers. This example restates the three RFC1918 private ranges, since setting the list replaces the default, and appends loopback:

```yaml
upstream:
  allowed_ips:
    - 10.0.0.0/8
    - 172.16.0.0/12
    - 192.168.0.0/16
    - 127.0.0.0/8       # loopback, for local testing only
```

The last entry is meant for local testing and nothing else.